**I keep seeing `max_tokens=20000` in Python examples that want very long output. Why that number and not something bigger?**

It sits just under a threshold in the Anthropic Python SDK, which requires streaming when `max_tokens` is above about 21k. A non-streaming Claude Messages API call that aims for a very long output therefore uses a value such as 20000:

```python
response = client.beta.messages.create(
    model="claude-opus-5-6",
    max_tokens=20000,
    messages=[
        {"role": "user", "content": "Large input that uses most of context window..."}
    ],
)
```

To ask for more than about 21k tokens from the Python SDK, stream the request. With a large input like this one, the response can stop with `model_context_window_exceeded`, meaning that it hit the context window limit before `max_tokens`.